**I've built agents before and don't need another overview of trends. My understanding is that Anthropic's "Building Claude Commerce Agents" webinar gets into guardrails and deployment. Is that correct?**

Yes, both appear among the three learning goals that Anthropic lists for "Building Claude Commerce Agents". The first goal is how to get started with the harnesses, patterns and guardrails for consumer and merchant commerce agents. The second is patterns of successful deployment, and the third is key use cases across industries and applications. Since the material on harnesses and guardrails is described as getting started, an experienced builder should expect that part to be an entry point. The webinar is on demand and features Ali Shazal of Anthropic's Applied AI team and Nick Hernandez, Anthropic's GTM Lead for Commerce.